Two engineers at a hotel-booking site set up Claude API access on separate days. One configured the identity server, the other configured the service that publishes signing keys, and each typed a different hostname.

Workload Identity Federation with SPIRE, the open-source SPIFFE reference implementation, needs those two settings to agree on one URL. SPIRE Server's `jwt_issuer` becomes the `iss` claim in every JWT-SVID, the signed token that a workload presents. The `domains` list of the SPIRE OIDC Discovery Provider determines the host that serves the discovery document and the JSON Web Key Set (JWKS). Anthropic matches `iss` against the registered issuer and fetches keys through that issuer's discovery document, so the shared URL is what the team registers with Anthropic.

```text
# server.conf, inside the server block
jwt_issuer = "https://oidc-discovery.prod.example.com"

# oidc-discovery-provider.conf
domains = ["oidc-discovery.prod.example.com"]
```